The Zoho Show plugin for Claude includes two slide media tools and three structured-content tools among those on its Claude marketplace listing. The media pair is named for audio and pictures, and the structured trio is named for charts, flowcharts and tables. The five identifiers, with the media tools first, are:

```
createSdkPresentationSlideAudio
createSdkPresentationSlidePicture
createSdkPresentationSlideStructuredChart
createSdkPresentationSlideStructuredFlowchart
createSdkPresentationSlideStructuredTable
```